**"A faster, more governed way to create and manage your brand content"**

Speed and governance are the two qualities claimed in the phrase "a faster, more governed way to create and manage your brand content." The phrase covers two activities, creating brand content and managing it. It comes from a plugin listing in the Claude marketplace on claude.com, where it describes the plugin that connects Claude to brand guidelines, assets and creative templates. That plugin is Frontify.